**One error and every later turn gets skipped**

*After a single failed click, my browser agent never runs another action, even in new turns. My `failed` variable is declared at the top of the function. Bug?*

Yes, the flag is scoped too widely. The browser use tool's stop rule covers the rest of the current turn only, so set the flag to false at the start of each turn's calls. With the beta browser toolset in Anthropic's Python SDK and no tool runner, the flag comes from each result's `is_error` field:

```python
failed = False  # once per turn, before looping over the calls
```

```python
result = browser.tool_result(call)
failed = bool(result.get("is_error"))
```

The TypeScript SDK version declares `let failed = false;` inside the turn loop and updates it with `failed = result.is_error === true`, after `await browser.toolResult(call)`. In both, `browser` is your driver instance.